**Carrying messages over between MCP sampling requests**

Keeping the conversation from one server-initiated LLM call and holding it for the next call goes against the Model Context Protocol (MCP) specification. The feature involved is sampling, which lets a server request completions through the client. Its rule reads that the list of messages in a sampling request SHOULD NOT be retained between separate requests. The rule applies in protocol version `2026-07-28`, the same revision that deprecates sampling and tells new implementations not to adopt it.